**`anthropic-version` and `anthropic-beta` on Get Bundle Repositories**

`anthropic-version` and `anthropic-beta` are both optional headers on Get Bundle Repositories, the beta Claude API endpoint `GET /v1/organizations/claude_tag/bundles/{bundle_id}/repositories` that lists a Claude Tag Bundle's GitHub repositories. The first is a string. The second is an array of AnthropicBeta values. Anthropic's example request for the endpoint sends both, with these values:

```
anthropic-version: 2026-10-21
anthropic-beta: experimental-claude-tag-2026-10-21
```